`agent_identity.wag.authorization_servers` entries, used for workload authorization grants (beta) in self-hosted Claude Managed Agents, have a `urls` setting, but it doesn't limit where MCP requests can go. Anyone who can save an agent or start a session can have your server send MCP requests to any path on the allowed hosts and ports. Never allow a port where a service trusts requests from your network.